Claude via AWS AI Factories, announced as available by Anthropic on Dec 2, 2026, runs on a dedicated deployment located in the enterprise's own data center. Responsibility is split between two parties. AWS builds the deployment and operates it. The customer supplies three things: the data center space, the power, and the cooling. The offering is open to enterprises in approved geographies.